**How long can Claude keep working for a user after the Enterprise IP allowlist cuts them off? I want numbers.**

It depends on the kind of work. A task that Claude is already carrying out in a chat can continue for up to 24 hours after the block. Cloud scheduled tasks have no time limit: they keep starting runs on schedule or on GitHub events. That applies to scheduled tasks in Cowork and in the unified Claude experience, and to Claude Code cloud scheduled tasks. Meanwhile the blocked user has little control. From outside the list, they can't open or control that chat, and they can't open or change those scheduled tasks in the Claude apps. The Claude Enterprise allowlist is in beta.